Registration went through for the key that a sports-statistics site created in AWS KMS, and the developer assumes that both of the site's Claude workspaces are now encrypted with it. Only half the work is done. A customer-managed key (CMEK) on Claude Platform, a key the organization holds and Anthropic encrypts data with, is set up in two stages. Stage one is creating it in the key management service and registering it with Anthropic. Stage two is attaching it, once for every workspace that will use it. Timing matters for stage two. The match-recap workspace is already serving traffic, so the key can take up to a day to take effect there. The fantasy-league workspace hasn't launched, and its key should be attached before the first request arrives. Each attachment is permanent and needs an Organization Admin.